**Q: Are custom tool results in Managed Agents limited to plain text? My tool does web lookups and I'd like to return titles and URLs.**

Text is one of four options. In the Claude API's beta Managed Agents sessions, the optional `content` array of a `user.custom_tool_result` event holds text blocks, image blocks (base64 data or a URL), document blocks (base64 data, text or a URL) or search result blocks. A `search_result` block contains a web search result and suits your tool:

```json
{
  "type": "search_result",
  "source": "https://example.com/tides",
  "title": "Tide tables",
  "content": [{"type": "text", "text": "High tide is at noon."}],
  "citations": {"enabled": true}
}
```

`source` is the result's URL, and `citations.enabled` says whether citations are enabled for it. `source`, `title` and each `text` need at least one character.